Who created, last updated or archived an Anthropic service account is something Terraform can read, with each actor given as a tagged ID of the `user_` or `svac_` kind. The creator of this named non-human identity appears in `created_by_actor_id`, the most recent updater in `updated_by_actor_id`, and the actor responsible for archiving in `archived_by_actor_id`. The Anthropic Terraform provider exposes the three as read-only strings on its `anthropic_service_account` data source.